**New to GCP here. I run Claude Code through Google Cloud's Agent Platform and got `Google Cloud authentication failed`. What do I actually check?**

Two things need confirming. First, make sure the IAM roles Claude Code requires are granted to the identity you authenticate with. Second, make sure the model is enabled for your Google Cloud project, and request model access if it isn't.

There are two exceptions. If you set `CLAUDE_CODE_USE_ANTHROPIC_GOOGLE_CLOUD`, use the steps for Claude Models on Google Cloud (Anthropic managed) in place of these checks. And if the message's hint says credentials are managed by this environment, the app that launched Claude Code owns the credential, so retry or contact your administrator.